Claude Code dynamic workflows is a capability in Claude Enterprise custom roles that gives members access to dynamic workflows in Claude Code. A dynamic workflow lets Claude run a large engineering task from start to finish in a single session, with migrations, audits, and codebase-wide bug hunts as examples. These runs can last for hours, and they use more tokens than a typical session.